A coding assistant built on the Claude API starts each session with a few tools. When the user first mentions a database, the app inserts a query function at the front of the tools array. The very next request loses the reuse of cached content that the session had enjoyed.

Adding a tool mid-conversation, as with this prepend, breaks the prompt cache. The alternative on the Claude API is deferred loading combined with tool search. The developer declares the database tool from the first request with `defer_loading: true`, then lets tool search load it inline, so nothing has to be added to the array later.

One constraint applies: at least one tool must remain non-deferred, and the tool search tool itself should never be deferred. Deferring everything returns the error `At least one tool must have defer_loading=false`.